So that nobody can reuse them, erase the saved account ID, `state`, `nonce`, and code verifier once linking ends in success or an error. Earlier, confirm that the saved account still owns this browser's session; if not, send the user to an error page and leave the code unexchanged. With that confirmed, no email lookup happens: the ID token's `sub` claim, which identifies the user to your app, goes on the saved account, unless another account holds it, which calls for an error. These steps finish adding Sign in with Claude (beta) to a logged-in account.